**Writing memory versus synthesizing it**

Two different processes shape what an agent in Claude Managed Agents remembers, and they work at different scales.

The first is incremental writing. During a session, the agent adds to its memory store as it goes, and each write is local. A tutoring agent may note in one session that a student is starting fractions and, many sessions later, that the same student has moved on to ratios. Repeated over time, this habit leaves duplicates, contradictions and outdated entries.

The second is synthesis, which is the work of a dream, available as a research preview on the Claude API. A dream takes the existing store plus 1 to 100 past sessions and produces a new store in which duplicates are merged, stale or contradicted entries give way to the latest value, and fresh insights from the transcripts are added.

Guidance for a dream should match that wider scale. The optional `instructions` field (`Instructions` in C# and Go) reaches every part of the pipeline: which material is read closely, which entries are merged or dropped, and how the output store is laid out. For the tutoring agent, suitable guidance might be:

- a focus area: "Concentrate on each student's current topic and recurring mistakes."
- protected content: "Keep the grading-rubric entries unchanged."
- a store-wide convention: "Organize entries by student."

A request such as "replace the word fractions with ratios in the third entry" belongs to the smaller scale. The dreaming pipeline is not an editor of the store's text, and directives that target specific lines generally change nothing. That edit is made with the Memory Stores API, directly on the output store.